**Where does the structured outputs schema go now? Go service, coming from Claude Opus 4.1 to Claude Opus 5.6.**

Put it in `OutputConfig.Format`, the Go name for `output_config.format`. The older `output_format` parameter is deprecated, so code that migrates from Claude Opus 4.1 or Claude Opus 4.5 should move its value to the new location. The other SDK spellings are `output_config.format_` in Ruby, `outputConfig.format` in Java and PHP, and `OutputConfig.Format` in C#.

If `output_format` is still sent in the request body, the API responds with a 400 error. The exception is a request that adds the `structured-outputs-2025-11-13` beta header, which avoids that error, although the parameter remains deprecated.